**My MCP server wants the user's go-ahead before it kicks off a long job. Should it create the task first and then ask?**

For input needed up front, use the other mechanism. SEP-2663, the MCP Tasks Extension proposal created 2026-04-27, divides the cases by timing relative to the `CreateTaskResult`, the task handle returned for a `tools/call`.

- **Before returning a `CreateTaskResult`**, for example to decide whether to proceed, the server uses the SEP-2322 multi round-trip request flow on the original request.
- **During task execution**, the server uses the task's `inputRequests`/`inputResponses` mechanism, where requests appear in `tasks/get` responses and answers come back through `tasks/update`.

A go-ahead that determines whether the job starts belongs to the first case, while a question that arises midway through the job belongs to the second.